**Roots in the Model Context Protocol**

Roots are a feature of the Model Context Protocol (MCP) for granting an MCP server access to specific directories. They serve two purposes: they set security boundaries around that access, and they support user-friendly file discovery. Using roots is the way to handle file access safely with an MCP server.